At 90% of the context window or more, the band above the Claude Code prompt reads ↯ Compact soon, the last of five forecast levels. One step below, from 75% to 89%, it reads ☇ Storm. The range from 50% to 74% is ☂ Showers, 25% to 49% is ☁ Cloudy, and anything under 25% is ☀ Clear. These thresholds turn a usage percentage into a weather icon and word, and they belong to the Token Weather mod in the anthropics/claude-code-playground repository.